Lucas writes the iPhone app for a real estate agency that runs remote home viewings over embedded Zoom calls. His Android colleague can already tell whether Zoom's AI assistant is on during a call, and Lucas wants the Swift equivalent.

The iOS example in the AI Companion Integration guide of the partner-built Zoom plugin (repository anthropics/knowledge-work-plugins) uses the same controller that the native Meeting SDKs share, `InMeetingAICompanionController`. On iOS the path to it starts at `MobileRTC.shared()` and goes through the meeting service:

```swift
let aiController = MobileRTC.shared().getMeetingService()?.getInMeetingAICompanionController()

if let isEnabled = aiController?.isAICompanionEnabled() {
    print("AI Companion enabled: \(isEnabled)")
}
```

The call `isAICompanionEnabled()` reports whether AI Companion is on. Because the example reaches the controller with optional chaining, it unwraps the result with `if let` before printing it.